Picture asking Claude to build a tool that calls an LLM and therefore has to name a model by its identifier. Your prompt should settle which model is the default and how its identifier is spelled. One way to phrase it for Claude Opus 5.6 is: "When an LLM is needed, please default to Claude Opus 5.6 unless the user requests otherwise. The exact model string for Claude Opus 5.6 is claude-opus-5-6." The identifier `claude-opus-5-6` is the model ID, and a prompt pairing it with the model's name is a model string prompt.